Prompt engineering has a defined reach in Anthropic's guide for Claude. The guide focuses on success criteria (the definition of success for a use case) that a developer can control through the prompt. It also warns that not every criterion, and not every failing eval (an empirical test against those criteria), is best solved by prompt engineering. Latency and cost are its examples: a different model can sometimes improve them more easily.